Even with a correct SAML attribute mapping, Google Workspace can send Claude a login email that differs from the one SCIM provisioned, because a separate field controls the address presented at sign-in. When that field is set to an alias or a custom schema field, the values can diverge for Claude Enterprise plans and Console organizations using SCIM provisioning. Admins should review it in addition to the attribute mapping and choose Basic Information → Primary email. The field is Name ID, located under SAML → Service provider details.